For a non-lawyer who needs a licensed professional to review a proposed trademark, two routes are suggested. One is the member directory of registered trademark practitioners kept by the International Trademark Association (INTA). The other, described as the fastest starting point, is the referral service of the professional regulator: a US state bar, the SRA or Bar Standards Board for England & Wales, the Law Society for Scotland, Northern Ireland, Ireland, Canada or Australia, or a local equivalent elsewhere. This guidance appears in the non-lawyer gate of `/ip-legal:clearance`, the trademark triage skill in the ip-legal plugin of Anthropic's claude-for-legal repository.